When material is spread across papers, articles, personal notes, and the results of web searches, and the goal is one coherent summary or report, the job fits Claude Cowork. The same holds for someone with interviews, lecture recordings, or meeting notes who wants the action items, key points, and themes pulled out. These uses are called research synthesis and transcript analysis. Cowork runs them as multi-step tasks for people on paid Claude plans.